**Glossary: session events in Claude Managed Agents (beta)**

**Session.** A stateful resource in which an agent does its work. Its transcript persists until you delete it. The session event stream is not eligible for Zero Data Retention (ZDR), with one exception: self-hosted Managed Agents under Legacy ZDR.

**Event.** The unit of communication between an application and a session. An application works with events in three ways. It opens a stream to watch the agent in real time, it sends events to direct the session (which includes interrupting or redirecting it while it runs), and it answers when the session pauses for input.

**`user.*` events.** Events that travel from your application to the agent. They start a session and steer it as the work progresses.

**`system.message`.** The other kind of event that your application sends. It appends system-level context.

**Session, span and agent events.** The three groups that travel back to your application. Together they report the state of the session and the progress of the agent.

**Event type string.** The name of an event on the stream, in the form `{domain}.{action}`. In `session.status_idle`, the domain is `session` and the action is `status_idle`.

**`agent.message`.** The event that carries the agent's response text. It is buffered, which means it is emitted only after the model request that produced it completes.

**Event delta previews.** The feature to use when text must be rendered while the model is still generating it, since `agent.message` arrives only afterward.

**Webhook event types.** A set of names separate from the stream's. Some of them differ: webhooks use `session.status_idled` where the stream uses `session.status_idle`, so a webhook handler has to match the webhook spelling.